A green check on a pull request's plan job says nothing about whether that plan can be applied. The `ant` CLI's preview mode exits 0 even when the plan for your Claude API resources is blocked, so a reviewer has to read the printed text to notice the problem. The preview is still worth running on pull requests, because it shows the planned changes without applying them and without writing the `claude-lock.json` lockfile. The flag behind this informational mode is `--dry-run`, and the CI command for it is `ant apply --dry-run .`.